**Q: After uploading a plugin version, can I see from the response which skills ended up in it?**

Look at `components`. In the Claude Enterprise Plugins API, the object returned by Create Plugin Version (`POST /v1/organizations/plugins/{plugin_id}/versions`) includes this array to show what the version contains. An excerpt from an example response:

```json
"components": [
  {
    "description": "description",
    "name": "review-pr",
    "type": "skill"
  }
]
```

That entry has three fields, `description`, `name`, and `type`, and it describes a skill called `review-pr`. One caution for your parsing code: `components` can be null instead of an array, which happens when the version's contents were not enumerated.